Users of a meal-planning app describe dishes in their own words, and Claude, called through the Claude API, tags each dish with a cuisine from a fixed list of 180 options. Now and then the tagging function receives a value such as "Mediterranean fusion," which is not on the list, and the save fails.

A fixed list of allowed values in a tool's schema is an enum. When Claude passes values outside an enum, the likely cause is either that strict mode (`strict: true`) is missing or that the enum is too large. The fix is to shrink the enum or to add `input_examples` that show valid choices. The meal-planning developer could merge the 180 cuisines into a much shorter list, or keep the list and add `input_examples` to the tool with real entries such as "Greek" and "Thai."